**The `fields=` parameter in Google Drive API v3**

`fields=` selects exactly which response fields a Google Drive API v3 request returns. The reference in the google-drive-api skill (google-drive plugin, anthropics/claude-tag-plugins) advises passing it on every request, because the default field set is minimal. The wildcard form `fields=*` is reserved for exploring and should never appear in production loops. A typical selection, used on `GET /about`, looks like this:

```
fields=user,storageQuota,exportFormats,importFormats
```